A value such as "one-2026-11" tells you which statement a member saw before choosing to move Claude Design projects to claude.ai artifacts at a HIPAA organization. Whenever the statement's wording changes, the identifier changes with it, which lets you tell one wording from another. The Compliance API puts this identifier in the `statement_id` field of `design_project_statement_accepted` activities, which you retrieve with `GET /v1/compliance/activities`.